# Troubleshooting: live SessionStore tests are skipped (Claude Agent SDK for Python)

**Symptom.** You run the live end-to-end tests for the S3 or Redis reference `SessionStore` adapter, the example backends that mirror agent transcripts to external storage, and pytest reports them as skipped.

**Cause.** The live suites talk to a real server and stay skipped until environment variables point them at one.

**Fix for S3.** `tests/test_example_s3_session_store_live.py` needs a real S3-compatible backend, such as a local MinIO container with a bucket already created. Set these variables and the tests un-skip:

- `SESSION_STORE_S3_ENDPOINT`
- `SESSION_STORE_S3_BUCKET`
- `SESSION_STORE_S3_ACCESS_KEY`
- `SESSION_STORE_S3_SECRET_KEY`

**Fix for Redis.** `tests/test_example_redis_session_store_live.py` depends on `SESSION_STORE_REDIS_URL`:

```bash
docker run -d -p 6379:6379 redis:7-alpine
SESSION_STORE_REDIS_URL=redis://localhost:6379/0 \
    pytest tests/test_example_redis_session_store_live.py -v
```

**If no server is available.** Run the unit tests, which use in-process mocks. `moto` stands in for S3 and `fakeredis` stands in for Redis:

```bash
pytest tests/test_example_s3_session_store.py -v
pytest tests/test_example_redis_session_store.py -v
```

If these are skipped too, the optional dependency group is probably missing, because the unit tests use `importorskip`. Install it with `pip install -e '.[dev,examples]'`.

**Related symptom: the backend holds no test data after a live run.** This is expected. An S3 run works under a random key prefix and removes everything below it on teardown. A Redis run writes under a random `test-{hex}` prefix, then uses `SCAN` and `DEL` to clear it at the end.